During a brief network failure, every user of Kwame's farm-equipment server was told that their login was invalid. His code caught all token errors the same way, though the tokens were fine.

A `verify_token` method for the Model Context Protocol (MCP) Python SDK should separate the two cases. When PyJWT can't reach the JWKS endpoint, where the authorization server publishes its keys, it is an outage and says nothing about the token, so `jwt.PyJWKClientConnectionError` is re-raised. Any other `jwt.PyJWTError` returns `None`, which gives the client a `401` challenge.

```python
try:
    signing_key = await asyncio.to_thread(
        self.jwks_client.get_signing_key_from_jwt, token
    )
    claims = jwt.decode(
        token,
        signing_key,
        algorithms=["RS256"],
        issuer=ISSUER,
        audience=MCP_SERVER_URL,
        leeway=30,
        options={"require": ["exp"]},
    )
except jwt.PyJWKClientConnectionError:
    raise
except jwt.PyJWTError:
    return None
```

Both the key lookup and the decoding sit inside the `try` block.